**Testing and documentation practices in plugin-dev**

The plugin-dev plugin (Plugin Development Toolkit) has skills that emphasize testing and documentation best practices for Claude Code plugins. On testing, they advise validating configurations before deployment, testing hooks with sample inputs, and using debug mode:

```bash
claude --debug
```

On documentation, they call for clear README files, documented environment variables and usage examples.